An integration that needs to receive Zoom events has two delivery options in Claude's Zoom plugin. The webhook route involves subscriptions, signature verification and handlers, and the slash workflow that sets these up is `/setup-zoom-webhooks`. When WebSocket delivery fits better than webhooks, the plugin offers a separate workflow for Zoom WebSocket event delivery, named `/setup-zoom-websockets`. Both belong to the plugin in `anthropics/knowledge-work-plugins`.